**Timeline: how a renewal register fills up and stays in use**

The commercial-legal plugin in Anthropic's claude-for-legal repository keeps contract renewals in a register maintained by its renewal-tracker skill. The register passes through these stages.

**At the start: a bulk load.** With MCP connections available and the register empty or stale, the skill's Mode 3 applies. Two searches are made. The first asks the CLM (contract lifecycle management system) for all agreements that have status "Active" and a renewal date field. The second asks DocuSign for completed envelopes from the last 24 months with "subscription", "renewal" or "auto-renew" in their metadata. For every match, Claude is to extract the renewal mechanics and add an entry.

**Right after the load: the leftovers.** Some agreements will have metadata that doesn't settle the renewal date. The skill has those flagged, because a human needs to read those contracts.

**From then on: ingest at review time.** The scan is a one-time bulk load, and later renewals arrive through Mode 1. A review run by saas-msa-review or vendor-agreement-review that finds a renewal clause hands over a record, which Claude is to append. Where the counterparty is already in the register, Claude is to ask whether the new record replaces the old one (a renewed agreement) or describes an additional agreement.

**On a schedule: the report.** The plugin's renewal-watcher agent runs the skill weekly by default. Its primary output is Mode 2, the "coming up" report of approaching cancellation deadlines. The agent posts that report to the channel named under `## House style`, in the entry for where work product goes, in `~/.claude/plugins/config/claude-for-legal/commercial-legal/CLAUDE.md`.